A film-location scouting firm is wiring a Claude agent to its photo-index MCP server the hands-on way, with no identity federation. An intern offers to paste all the connection values into the team's shared notes so everyone has them.

One of those values should stay out of the notes. An MCP tunnel (research preview on Claude Platform) deployed without programmatic access needs two inputs beyond the tunnel ID and domain. The first is the tunnel token, revealed in the Claude Console by clicking the eye icon next to **Token** on the tunnel's detail page. It must be treated as a secret and belongs in the secret store of the tunnel stack, the software running inside the firm's network.

The second input is a CA certificate, which the firm generates itself and registers on the tunnel.